**Q: New to this. My Python bot falls back fine on turn two, but how do I stop turn three from trying the model that just declined?**

Use `BetaFallbackState` from the Claude Python SDK. It's part of client-side fallback, the beta middleware that retries refused Messages requests on other models. The state object records which model took over after a refusal, so later turns in that conversation skip the one that declined. For example, if `claude-opus-5-5` refuses and `claude-opus-4-8` answers, the state remembers the takeover for the turns that follow. Two rules apply. Create one state object for each conversation, and apply that same object to every request in the conversation, not just the first. In Python you do that by wrapping each `client.beta.messages.create(...)` call in `with state:`.